**Q: My bank issued me a new card. If I add it to my Claude Ultra subscription, do I need to mark it as the default so the old one stops getting charged?**

No extra step is needed. For a Claude Pro, Max, or Ultra subscription purchased on the web, go to Settings > Billing, click "Update" next to your payment method, enter the new card details, and click "Update" to save. The new card becomes your default payment method, all future subscription renewals are charged to it, and the previous card is no longer billed. If you subscribed through Claude for iOS or Claude for Android, change the payment method in your Apple App Store or Google Play account.